The active tab is where four Claude Messages API browser actions land when the input names no tab. This holds for `key`, `hold_key`, `hover` and `javascript_exec`, which press keys, hold keys, move the cursor and run JavaScript respectively. Each of their inputs has an optional field, a string or null, for choosing the tab to act on, and that field is `tab_id`. The `key` input below omits it, so "Escape" is pressed in the active tab:

```json
{
  "text": "Escape"
}
```